The finance lead at a software company is valuing her own business ahead of a board meeting. She wonders whether her spending on selling, product development and administration looks normal relative to sales.

Typical ranges appear in the `dcf-model` skill, which belongs to the model-builder plugin in Anthropic's financial-services GitHub repository and guides Claude in building discounted cash flow (DCF) models. Each range is a share of revenue. Sales & Marketing typically runs 15-40%, depending on business model. Research & Development is typically 10-30%, a figure that the skill gives for technology companies, so it applies to her case. General & Administrative is typically 8-15% and shows leverage as a company scales, meaning that its share falls as revenue grows. The skill provides these ranges within its instruction that operating expenses should model realistic operating leverage.